**Any real numbers for a Claude request-routing classifier? Accuracy, speed, cost?**

One example is cited in an evaluation answer in the Claude Cookbook guide "Retrieval augmented generation" (July 2, 2024). That Claude classification example, which routed requests, was measured on three metrics:

- Accuracy: 89.01%
- 95th percentile response time: 1.61 seconds
- Average cost per request: $0.0004

The 95th percentile figure means 95% of responses arrived within 1.61 seconds. These values describe that one example as cited in July 2024. They are separate from the RAG pipeline's own results in the guide, where end-to-end accuracy went from 71% to 81% with Claude 3 Haiku generating and Claude 3.5 Sonnet judging.